# Tenant restrictions in Claude for Government

A tenant restriction is a network-level control for Claude for Government. It is meant for the IT and network administrators who run an agency's outbound web proxy or secure web gateway, and it limits which Claude for Government tenants can be reached from that agency's network. The proxy attaches a list of allowed tenants to every outbound request, and Claude for Government turns away any request that authenticates as a tenant missing from the list.

The list travels in an HTTP header named `Anthropic-Allowed-Tenant-Ids`, whose value is a comma-separated series of tenant IDs. It is injected by a network appliance that can inspect and modify HTTPS traffic, such as a forward proxy, a secure web gateway or a similar device. The appliance adds it to each request that it forwards to Claude for Government.

Claude for Government evaluates every request by comparing the authenticated user's tenant with the header:

| Header | User's tenant | Result |
|---|---|---|
| Present | On the list | The restriction does not block the request |
| Present | Not on the list | The request is refused |
| Absent | Any | No restriction applies |

The first row is not a grant of access. A tenant restriction can only narrow what a person can reach. Someone who wants to use a listed tenant must still hold valid credentials for it, and listing a tenant in the header never lets in a user who does not already belong to that tenant.